**Q: Reviewing an anthropic-sdk-rust PR. It breaks a CLAUDE.md rule and adds a public option the description never mentions. Severity?**

Both are Important, the label that REVIEW.md, the review instructions in Anthropic's anthropic-sdk-rust repository, applies to these findings as well as to functional bugs. For a violation of the repository's `CLAUDE.md`, the reviewer is told to quote the rule that was broken.

The unlisted option is a separate finding. Any new public name, parameter or option that the pull request description does not list is reported as Important. The test there is whether the description lists it.